Contribution metrics, in public beta for Team and Enterprise organizations, add three measurements to the Claude Code analytics dashboard once they are enabled:

- **Pull requests merged**: total PRs merged with and without Claude Code assistance, for the organization and for each user.
- **Lines of code committed**: total lines committed with and without Claude Code assistance, also at both levels.
- **Pull requests opened per user**: individual PR activity across the team.

The figures come from correlating Claude Code session activity with GitHub commits and pull requests.